The compliance Activity Feed is the place to look for prompts that an organization's AI security server denied before they reached Claude. According to Anthropic, "every denial lands in the compliance Activity Feed". The denials in question come from inference hooks, the feature announced in beta for Enterprise organizations on August 5, 2026, which holds governed prompts for the server's allow or deny verdict.